**Q: Can Claude Tag be made responsible for a target, like our queue never getting older than a day? And what happens when it hits something only I can decide?**

It can. Owning an outcome is one form of standing responsibility, the ongoing job you hand Claude Tag in a channel so that it works toward a goal without being asked each time. The outcome is a specific thing you want achieved or maintained, such as a queue kept under a day old or a migration completed by quarter end. Claude watches whatever affects that result and acts on the pieces it is able to move. The parts that need a decision come back to you, along with Claude's recommendation.